In `<frontend_aesthetics>`, the general-purpose design prompt for Claude that Anthropic published on November 12, 2025, the backgrounds item steers Claude away from solid colors as a default. It asks for atmosphere and depth and offers three ways to get them: layered CSS gradients, geometric patterns and contextual effects.

```
- Backgrounds: Create atmosphere and depth rather than defaulting to solid colors. Layer CSS gradients, use geometric patterns, or add contextual effects that match the overall aesthetic.
```